Each new conversation with a meal-kit company's planning agent starts from zero: it has forgotten that a customer dislikes cilantro and cooks for four. The developer has already saved those details but needs the next run to see them.

Claude Managed Agents connects saved knowledge to a run through a memory store (public beta), a persistent collection of small text documents. The store is listed in `resources` when the session is created with the Python SDK:

```python
session = client.beta.sessions.create(
    agent=agent.id,
    environment_id=environment.id,
    resources=[
        {
            "type": "memory_store",
            "memory_store_id": store.id,
            "access": "read_write",
            "instructions": "User preferences and project context. Check before starting any task.",
        }
    ],
)
```

Two fields are required: `type`, set to `"memory_store"`, and `memory_store_id`, an ID starting with `memstore_`. Both `access` and `instructions` are optional, and `access` defaults to `"read_write"`. This is a session call under the `managed-agents-2026-04-01` beta header, and the store can be attached only at creation.